**New to this. I'd like to turn Anthropic's sample Python loop for async tools into a chat. Can I just append what the user types to the last message?**

Not without changes. The reference loop for async tools on the Claude Messages API, where slow tool calls get their results later, sends one user message, at the start. Its function for adding tool results, `add_results`, expects the last message to hold nothing but results, and it rebuilds that message. User text placed there breaks that assumption.

Store what the user types separately from the results. Then make `add_results` the builder of every `user` message, so that it combines the two each time. Order matters inside the message: the tool results go first, and the user's text comes after them.